**`system.message` in Claude Managed Agents**

`system.message` is an event that you send to a Claude Managed Agents (beta) session to give the agent privileged system-level context. It works on models that support mid-conversation system messages. The context is not limited to one exchange: it applies to the turn that accompanies the event and to every subsequent turn of the session. A detail such as the user's timezone, once sent this way, continues to apply in later turns.